**I created a Keycloak user for my agent. How does Keycloak know they belong together?**

*New to this. It's a self-hosted Claude Managed Agents deployment, and I was about to paste the agent ID into both link fields.*

The connection is an identity provider link, and the two fields take different values. Open the user's **Identity provider links** tab and link the provider that represents your deployment. Then fill in:

- **Username:** the agent ID.
- **User ID:** the `sub` from the agent's workload authorization grant (the grant that the deployment signs), not the bare agent ID.

That `sub` is the deployment's issuer URL with `wimse` instead of `https`, plus `/issuers/default/agent/` and the agent ID. Swap `default` for the tenant ID if the operator gave you one for this agent.